**My test call in the ZDR workspace fails with a data retention 400. Should I enable 30-day retention there to get past it?**

Leave 30-day retention off in that workspace. The test for zero data retention (ZDR) access is one request, sent through the workspace for eligible end customers, to a model that your Platform Zero Data Retention terms cover. Until access is on, that request returns either a `404` or the model-specific data retention `400` error. Contact your Anthropic account team if the error continues, or if that workspace turns out to have standard data retention. This test applies on the Claude API, Claude Platform on AWS, and Claude Models on Google Cloud (Anthropic managed).